Someone who wants to see how Claude intends to tackle a job before any work happens can arrange that with one instruction. In Claude Cowork, adding a request to the prompt that Claude share its plan and wait for approval creates that checkpoint. The user can then read the proposed approach, for example how a chart comparing revenue with GDP growth will be built, and give the OK.